A routine bet by a specialist can earn a high rating, so a high number does not count as evidence of insider trading. Polywhaler's listing attaches this warning to the trade score, the 0 to 100 figure that its plugin for Claude gives each Polymarket buy. What gets rated is the purchase rather than the person who made it. The figure is estimated algorithmically from public trading activity, makes no finding about anyone, and is not financial advice.